**Q: When our AI app does something odd, we waste hours arguing over whether the model or our own setup caused it. Has anyone found a quicker way to tell?**

A: Emergent described one in "The Claude Code guide for startups" (August 20, 2026). Mukund of Emergent explained that the company's app builder also uses Anthropic models behind the scenes. Because of that, when the team sees a behavior in its product, "we can quickly debug locally via Claude Code to tell whether it's model behavior or a harness issue." The reason he gave for this working is the shared use of Anthropic models across Emergent's product and Claude Code. He said it "has tremendously helped improve our triage cycles."